A developer at a ticketing company has already copied a tunnel token and made her own certificate for reaching an internal events MCP server from Claude. Opening the Helm chart, she finds no option labeled "manual" and needs to know which setting uses her own secrets.

The Helm chart for MCP tunnels on Claude Platform (research preview) has its own names for the two credential modes:

| Mode | Helm chart name | Value |
| --- | --- | --- |
| Programmatic access | Managed mode | `setup.enabled: true` (default) |
| Manual | External mode | `setup.enabled: false` |

In Managed mode the setup component obtains credentials through Workload Identity Federation. In External mode no setup component runs, and she supplies the token and certificate as secrets. Because Managed mode is the default, she must set `setup.enabled: false` explicitly.